**Q: If Claude already has sessions going in Slack when I attach a Claude Tag Bundle, are they left unaware of it?**

They get notified. A Bundle is a named set of access, such as connectors and repositories, that you attach to a Slack channel or workspace. Once the attach request goes through, Claude Tag informs the sessions running in that place that their access has changed. This holds for both kinds of attachment: a `slack_channel` target notifies running sessions in the channel, and a `slack_workspace` target notifies those in the workspace. The requests go through the Claude Tag API, a beta that only Claude Enterprise organizations can use.